A site reliability engineer's nightly job fetches one batch of the company's Claude keys and stops, so anything past the first batch never reaches his report. He needs a loop that walks the whole list.

The Claude API's List API Keys endpoint (`GET /v1/organizations/api_keys`, a beta organization endpoint) hands back the cursors he needs in every response. To move forward, he takes the response's `last_id` and sends it as `after_id` in the next request. To step back, he sends `first_id` as `before_id`.

```bash
curl -G https://api.anthropic.com/v1/organizations/api_keys \
    -d "after_id=$LAST_ID" \
    -H 'anthropic-version: 2026-10-21' \
    -H "Authorization: Bearer $ANTHROPIC_API_KEY"
```

Here `$LAST_ID` holds the previous response's `last_id`. His job repeats this until `has_more`, the boolean that reports further results in that direction, is `false`.